Wind holds come and go at a ski resort, so its guest chatbot inserts an operator note about lift policy on every turn and deletes the previous note to keep things tidy.

Both habits are wrong for a Claude model with preserved thinking. A mid-conversation system message (`role: "system"`, on a model that accepts system messages) should be sent only when something has changed. From then on it stays for the rest of the conversation exactly as written, because deleting or rewording it invalidates the thinking after it, and the request can get a 400 error from the prefix check.

When the gondola reopens, the bot appends a new message and keeps the old one:

```json
{
  "role": "system",
  "content": "The wind hold is lifted. You can recommend the gondola again."
}
```

A reminder for a single turn uses a different mechanism: a system message that clears itself.